**Resuming a chosen Claude Code session by ID or name**

When the conversation worth returning to is a specific one rather than simply the latest, the Claude Code CLI lets you point at it directly. Supply the session's ID or its name, followed by a query, to the `-r` flag. For a session called `auth-refactor`, the command looks like this:

```bash
claude -r "auth-refactor" "Finish this PR"
```

Written as a template, the command is `claude -r "<session>" "query"`.